A person who wants Claude to handle files kept on their own computer can find a plugin for that purpose in the Claude marketplace. The plugin does its work through a companion application on the computer, and its listing describes that application as free. Both the plugin and the application are called Desktop Steward, and the listing opens with the line "Let Claude work with your files safely through the Desktop Steward app on your computer."